Cache writes and cache reads are billed separately when Claude Mythos 5.2, the model for verified organizations, uses prompt caching. MTok below means one million tokens.

| Operation | Price |
| :---- | :---- |
| 5-minute cache write | $10 / MTok |
| 1-hour cache write | $16 / MTok |
| Cache read | $0.20 / MTok |

Both write prices are above the model's $8 / MTok base input price, while the read price is 2.5% of it. That percentage does not hold for every Claude model.